**Timezones in Claude Tag schedules**

Claude Tag schedules run in UTC. For that reason, each Slack message that sets up a routine (a job Claude runs on a schedule) should name the timezone you mean. Write "every weekday at 9am Pacific" or "every Friday at 3pm Eastern" rather than giving a bare clock time.